Shapes is a plugin listed in the Claude Marketplace under the line "Analyse your live people data, right in Claude". The plugin works through Shapes MCP, which the listing describes as connecting Claude directly to an organization's live HR (human resources) data. With that connection in place, a user can analyse people data from inside Claude. The listing names 24 tools and offers an "Add to Claude" link.